# Worked example: fetching a member's plugin from a child organization

An administrator at a parent organization wants the archive of a plugin version that sits in a member's personal marketplace in one of the linked child organizations. She holds a `read:org_audit` key created for all of the parent's linked organizations. A `read:compliance_org_data` key created the same way would also work, provided the Compliance API is enabled.

She calls the Download Plugin Version Archive endpoint of Anthropic's Plugins API and names the child in `organization_id`:

```bash
curl "https://api.anthropic.com/v1/organizations/plugins/$PLUGIN_ID/versions/$VERSION/content?organization_id=$CHILD_ORG_ID" \
    -H 'anthropic-version: 2026-10-21' \
    -H "Authorization: Bearer $ANTHROPIC_API_KEY"
```

`CHILD_ORG_ID` holds the child's UUID or its `org_`-prefixed ID. Had she typed the child's display name, which is neither form, the response would be a 400.

The call works for any organization under the parent that has access to the Plugins API. That API exists for Claude Enterprise organizations only, and it excludes Claude Platform (Claude Console) organizations and those with HIPAA readiness enabled. Naming an organization where the API is unavailable, or one that is not a child of the key's parent, yields a 404.

Her request counts toward 300 requests per minute for the organization the key was created in, or the parent if the key has no organization of its own. That allowance is shared by all Plugins API `GET` and validation requests.

The download may show up on the Compliance API activity feed as `claude_plugin_archive_accessed`, identifying her key, the plugin, the version and the member. That happens only while the child's activity events are captured and is not guaranteed even then. She receives the files either way.